The lead developer of a language-tutoring app is filling in a planning sheet with two open cells: which clouds can run the tutor agent, and whether lesson transcripts vanish by themselves.

For Claude Managed Agents, the first cell has four entries, all in beta: the Claude API, Amazon Bedrock, Claude Platform on AWS, and Claude Models on Google Cloud (Anthropic managed). The beta header is `managed-agents-2026-04-01`.

The answer for the second cell is no. A session is a stateful resource, and its transcript stays until the developer deletes it. For that reason Claude Managed Agents is not eligible for zero data retention (ZDR). The single exception is self-hosted Managed Agents under Legacy ZDR. If the tutoring team wants old lesson transcripts gone, the team has to delete them.